`--variant`, `--model` and `--reps` should survive when the Claude API skill's `runner-scaffold.mjs` is rewritten in a project's own language, such as Python. So should rep-aware filenames with resume, backoff, a per-case wall-clock ceiling and a failure sidecar. The rewrite also needs the harness-integrity gate, which is a sha over the runner file plus `_state.json.harness_paths`. On a mismatch the runner refuses to run until the user re-approves, and the AI agent never gives that approval.